**Designing the schedule: when do full listings run?**

*I'm laying out jobs for a Compliance API export of Claude Enterprise cloud sessions. Besides the `order_by=updated_at` poll, how often do I list everything?*

List every session from `GET /v1/compliance/apps/sessions/remote` in the default order (`created_at`, newest first) in three situations: once before your first poll, once after any gap longer than 30 days, and periodically in between.

The periodic pass covers what the poll can't see. Neither a status change nor a deletion advances `updated_at`, so neither is reported. Rarely, a session's activity time is stored late or never stored, and the poll silently skips that activity without an error. Retrieving a session's transcript doesn't rely on that timestamp, so the fetch still works for such sessions.